The maker of a home-renovation estimating app is happy with the Claude model that drafts its quotes, but wants a different model to supply the second opinion on tricky jobs. The app also writes that second opinion's text to a debugging log.

The app uses the advisor tool, a beta feature in which an executor model does the work and an advisor model gives it advice. Every executor model accepts Claude Fable 5.2 as advisor, so the drafting model can stay as it is. Only the `model` in the advisor tool definition changes:

```json
"model": "claude-fable-5-2"
```

The log needs attention before this ships. A Claude Fable 5.2 advisor returns its advice encrypted, which affects any code that reads the advice text. The developer should check the logging code against the advisor tool's result variants.